**The session-level event stream in a multiagent session**

The session-level event stream of a Claude Managed Agents (beta) multiagent session is the orchestrator's primary thread, which gives a condensed view of the whole run. Each worker researches in a session thread of its own and appears in this stream as delegation traffic. `session.thread_created` marks the spawning of a worker. `agent.thread_message_sent` marks the orchestrator passing a sub-question to one. `agent.thread_message_received` marks that worker's findings coming back.